The Lens Studio AI extension for Claude draws on two kinds of resource while a user works on Lenses for Snapchat and Spectacles, according to its Claude marketplace listing. The first is libraries, where it can search for and install packages, music, and assets. The second is Lens Studio's knowledge base, which the extension can query for help and best practices.